Whether a human reviewer at Anthropic or an automated safety pipeline decides to keep content past its standard retention window, an organization using Access Transparency on Claude Platform gets the same record. Human review is the usual trigger. The record's purpose is to show that the content's retention state changed, independent of who changed it, so automated initiation is logged too. On the Compliance API Activity Feed, that record appears with the type `cmek_preserve`.